The audit report format of the cookbook-audit skill, from the anthropics/claude-cookbooks repository, has four parts. The Executive Summary gives the overall score, 2-3 key strengths and 2-3 critical issues. Detailed Scoring offers a brief justification with specific examples for each scored dimension. Specific Recommendations is a prioritized, actionable list of improvements that refers to particular parts of the notebook. Examples & Suggestions shows excerpts from the notebook alongside concrete suggestions for improving them.